**Errors from Get Eligibility List**

Get Eligibility List, the beta Claude API endpoint with which Anthropic-approved platforms read one eligibility list version, has two error codes of its own. `eligibility_list_not_found` comes with HTTP status 404, and `authorization_check_unavailable` comes with HTTP status 503. Each code is the value of `error.details.error_code` in the response body. The endpoint can also return the general HTTP errors that any method can return.